QuickBooks in Claude had been used by more than 85,000 businesses through organic discovery alone, Anthropic reported on December 8, 2026. Anthropic added that 80% of those businesses were repeat users. The figures appeared in the announcement of the plugin that Anthropic built in partnership with Intuit.